**`--use-anthropic-git-proxy` and a reused clone**

`--use-anthropic-git-proxy` changes how a runner in a Claude Code self-hosted environment (public beta on Team and Enterprise plans) reuses its clone. Before each session, the runner sanitizes the clone's `.git/` directory: the object store and shallow state are kept, and the index is deleted. With no index, every session begins with a full working-tree checkout in place of the near-instant reset. The repository isn't cloned again, since the runner continues to fetch into the existing clone. Pre-warming submodules isn't supported under the proxy.